A developer pulls a month of hourly, per-member usage for a large Claude for Government organization. His export has exactly 1000 rows, which looks too round to be the whole month.

The Analytics API (beta) returns results in pages. `limit` sets the rows per page, from 1 to 1000, and its default is 1000, so he can't raise it further. Besides the `data` array of rows, each response has `has_more`, `next_page`, and `data_refreshed_at`. `has_more` says whether more rows remain, and `next_page` is the value that reads them: he passes it as the `page` parameter of the next request. He repeats until a response has these values:

```json
"has_more": false,
"next_page": null
```

`data_refreshed_at` is not part of paging. It gives the time the figures run up to.